On its own, the **Default model** of an organization-created (self-managed) seat tier in Claude for government covers users who haven't chosen a model or effort level in Claude Desktop's model picker. An owner who wants each new chat, task, and Code session to open on that model needs a further option, which works with Claude Desktop 2.110.0 or later once a default has been set. That option is **Always start with the default model**.